**Q: We hand out Claude Code settings by group. I assumed anyone we haven't put in a group just gets no managed settings. Right?**

Not quite. When your Claude Enterprise organization runs Claude Code managed settings in `rbac_groups` mode, there is a fallback called the default settings. A member who isn't in any of the RBAC Groups listed in `rbac_group_order` receives those default Claude Code managed settings. What matters is membership in a group on that list: someone whose groups are all missing from `rbac_group_order` also falls to the default.

To see what such members get, call `GET /v1/organizations/claude_code/managed_settings/rbac_group_default` in the Claude Code Managed Settings API (beta, Claude Enterprise only). If no default has been set, both `settings` and `updated_at` come back as `null`.